**`AuthServiceEventListener` and `ZoomSDKRendererDelegate` header templates**

`AuthServiceEventListener` and `ZoomSDKRendererDelegate` are the two example classes in the Zoom plugin's header templates for the Zoom Windows SDK, found in Anthropic's knowledge-work-plugins repository. The first derives from `IAuthServiceEvent` and includes `<auth_service_interface.h>`. The second derives from `IZoomSDKRendererDelegate` and includes both `<rawdata/rawdata_renderer_interface.h>` and `<zoom_sdk_raw_data_def.h>`. Each header starts with `<windows.h>` and `<cstdint>` and declares `using namespace ZOOM_SDK_NAMESPACE;`.

```cpp
// AuthServiceEventListener.h
#pragma once
#include <windows.h>
#include <cstdint>
#include <auth_service_interface.h>
#include <iostream>

using namespace ZOOM_SDK_NAMESPACE;

class AuthServiceEventListener : public IAuthServiceEvent {
public:
    // ... methods ...
};
```

```cpp
// ZoomSDKRendererDelegate.h
#pragma once
#include <windows.h>
#include <cstdint>
#include <rawdata/rawdata_renderer_interface.h>
#include <zoom_sdk_raw_data_def.h>
#include <fstream>
#include <iostream>

using namespace ZOOM_SDK_NAMESPACE;

class ZoomSDKRendererDelegate : public IZoomSDKRendererDelegate {
public:
    // ... methods ...
};
```